**The trust anchor for Claude apps gateway's RDS connection on AWS**

The connection string that Claude apps gateway uses for RDS for PostgreSQL, in the AWS example of anthropics/claude-code, sets `sslmode=verify-full`, and that mode needs a trust anchor. The image carries one in the form of the RDS CA bundle, fetched from `https://truststore.pki.rds.amazonaws.com/global/global-bundle.pem`. Because AWS rotates this bundle, it stays out of version control and is fetched whenever it is missing. The downloaded copy is saved under the name `rds-global-bundle.pem`.